**What are the scope options for `claude mcp add`, and where does each one get stored?**

Claude Code's `--scope` option decides who can use an MCP server and which file records it. It accepts three values:

| Scope | Who can use the server | Saved in |
|---|---|---|
| `local` (default) | You, in one project | `~/.claude.json`, under that project's path |
| `user` | You, in all your projects | `~/.claude.json` |
| `project` | Everyone who clones the project | `.mcp.json` in the project's root folder |

Decide who needs the server, and in which projects, before you add it. A tool you want everywhere but your teammates won't use belongs at `--scope user`. A server the whole team should have in a repository belongs at `--scope project`.